Suppose Claude requests four tool calls in one turn, and the application runs two concurrently and two in sequence. The reply to the Claude API is still a single user message holding four results, one per `tool_use` block. Results are not spread across several messages. Each one is a `tool_result` block, and the field that matches it to the call it answers is `tool_use_id`.